**Safety Case and Transcript storage** is one of two ways your team can read a kept copy of an API request or response under Enterprise Frontier Safeguards (EFS, beta, Claude Platform). The other is Anthropic flagging the copy for your review. Such copies may be kept, after your organization gets EFS access, by workspaces configured to retain data in Anthropic-managed storage or in your own bucket. Later changes to workspace or organization settings leave existing copies where they are.